`CountTokens` and `CreateInference` make up the inference group of IAM actions on Claude Platform on AWS, while `GetModel` and `ListModels` make up the models group. Each one authorizes a single route:

| Action | Route |
| --- | --- |
| `CreateInference` | `POST /v1/messages` |
| `CountTokens` | `POST /v1/messages/count_tokens` |
| `GetModel` | `GET /v1/models/{id}` |
| `ListModels` | `GET /v1/models` |

All four belong to the `aws-external-anthropic` namespace.